**Callback port forwarding for a remote MCP Inspector TUI**

The OAuth callback port is where the MCP Inspector TUI, the Inspector's terminal interface, waits for the browser redirect that completes authorization of an HTTP or SSE server. By default the listener is `http://127.0.0.1:6276/oauth/callback`, a loopback address on the host that runs the TUI. When that host is remote and your browser is on another machine, forward the callback port so that the redirect reaches the TUI's listener.